`/context` and `subscriptionType` both changed in version 0.3.352 of the Claude Agent SDK for TypeScript. Each category in the structured usage of `/context` gained an `id`, which lets a host find a row without matching its display name. In the account info, `subscriptionType` began to read "Claude subscription" for a subscription login whose plan is unknown, where it had read "Claude API".